**Can scopes be edited on an existing `ant` profile, or is the login flag the only route?**

They can be edited. `scope` is one of the config keys that `ant profile set` accepts in the Anthropic CLI, alongside keys such as `workspace_id` and `base_url`. It holds the profile's OAuth scope set, which `--scope` requests at login.

The edit alone doesn't change your access. Like other profile config edits, it doesn't rebind credentials that were already issued, and the new scope set takes effect only after a fresh login under that profile:

```sh
ant auth login --profile <name>
ant auth status
```

The second command shows what the active token carries. A privileged scope such as `org:admin` is granted only if your role actually has it.